You test a recipe-clipping agent and notice that some results reach Claude with no tab summary, although your code attached the tab list. That can be expected behavior in the browser use tool (`browser_toolset_20260801`).

Normally the API turns a `browser_state` block, your report of open tabs, into a `Tab Context` footer under the result's text. Three cases render no footer even with the block present:

- Any `zoom` result.
- A result with no `text` block, such as an image-only `screenshot`. The exception is a block that reports a download event: the API adds the download lines as a text block, and the footer follows them.
- A result whose `tabs` list is empty on a call that carried no `tab_id`, because there is no tab to name.

Check which member ran, whether you returned text, and whether `tabs` had entries.